**Q: The policy denying long-term Amazon Bedrock bearer tokens is written. Now where do I attach it: user by user, or somewhere higher up?**

For full coverage of an account, go higher. Attach it as a service control policy (SCP) to the member account in AWS Organizations. It then blocks the long-term tokens of every IAM user in that account, including users created afterward.

Attaching it to an individual IAM user blocks only that user's tokens, and there's a gap. The Amazon Bedrock console creates a new IAM user for each long-term token it generates, so tokens made there later belong to users your policy isn't attached to.

In either location, the policy needs one Deny statement for `bedrock-mantle` and one for `bedrock-runtime`, and it blocks use of the tokens rather than their generation.